**How do I get hold of the chat object in the Zoom Meeting SDK on Windows?**

Ask the meeting service for it. In the Zoom Meeting SDK for Windows, `IMeetingService` has a method `GetMeetingChatController()`, and it returns an `IMeetingChatController`, the interface through which chat is sent and received. The Windows chat example in the Zoom plugin for Claude (anthropics/knowledge-work-plugins) stores the result in a global pointer and stops if it comes back null:

```cpp
IMeetingChatController* g_chatController = nullptr;

void initializeChat(IMeetingService* meetingService) {
    g_chatController = meetingService->GetMeetingChatController();
    if (!g_chatController) {
        std::cerr << "Failed to get chat controller" << std::endl;
        return;
    }
}
```

Later steps in the example, such as registering a listener or sending a message, call methods on that controller.